A procurement coordinator has rerun a coatings comparison twice and wants to know where the current version lives. The supplier-quote-request skill of Claude for Manufacturing saves its bid comparison at one path:

```
sourcing-output/bid-comparison.html
```

It is an internal page in house style, kept as one file saved over the last run's. The reference of the sourcing event appears in its title, so the coordinator can confirm which request for bids it covers, and Claude's reply names the path. If she works somewhere that gives Claude no way to write a file, the skill tells Claude to print the whole comparison in the reply, in the page's order: provisional recommendation, next-step question, comparison table per quantity break, unsent draft supplier emails, then the detail.